**Stopping Claude from using a tool in a Python agent**

Out of the box, an agent built with the Claude Agent SDK for Python can reach every tool in the Claude Code toolset, among them Read, Write, Edit and Bash. A developer who wants to keep Claude away from Bash might try omitting it from `allowed_tools`, but that list is a permission allowlist and takes no tools away. Blocking a particular tool is done with `disallowed_tools`.